**Why chained MCP tool calls use up tokens**

Consider a task that reads a document, transforms it, and writes it to another place using Model Context Protocol (MCP) tools. If the output of each step goes through the model, tokens are spent and latency grows at every link of the chain. The cause is the round trip behind each invocation, where the model produces the call, the client runs it, and the entire result lands in the model's context. This style is known as direct tool calling.